# Onboarding memo: how our service talks to the browser use tool

Welcome. You'll be maintaining the code that lets `claude-opus-5-6` operate webpages through the browser use tool on the Claude API. The browser and the loop around it both belong to us.

A task starts when we send a Messages API request containing `{"type": "browser_toolset_20260801"}` in `tools` and a prompt that involves webpages, for example "Open example.com/docs and tell me how to get started." The model replies with `stop_reason: "tool_use"` and calls to member tools, which are individual operations like `navigate` and `read_page`. We run those calls in our browser and send the outcomes back. The exchange goes round until the reply is text for the user.

Outcomes are returned in a fresh `user` message. It holds one `tool_result` for each call, with `tool_use_id` set to that call's `id` and the call's `toolset_name`, `"browser"`, repeated on it.

We don't script the next step. The model studies what came back (page text, accessibility trees, screenshots and tab state) and asks for more member calls if it needs them. Otherwise it answers.

The outer sampling loop is nothing browser-specific: it's the standard agent loop with the browser toolset among the tools. One consequence matters if you extend the service. Should you declare another tool in the request, blocks whose `toolset_name` isn't `"browser"` will have to be sent to a handler of their own, because the browser code doesn't process them.